Cloudflare Containers, a container-free Cloudflare Worker, Daytona, Modal, and Vercel Sandbox can each host the sandbox for a Claude Managed Agents session without a host process polling for work. On these five platforms the trigger is the `session.status_run_started` webhook. A single agent and environment serve all of them, set up with `ant apply .` in the `webhook-demo/` directory. These webhook-driven options are part of the `self-hosted-sandboxes/` quickstart in Anthropic's claude-quickstarts repository.